**Q: My agent has a `code-review` skill attached, and the repo I'm mounting has one with the same name. Which one wins?**

Neither replaces the other. In Claude Managed Agents (beta), skills discovered in a mounted GitHub repository work side by side with those attached through the agent's `skills` array. When a repository skill has the same name as an attached one, both stay available, and the agent gets each with its own path. The same rule covers two mounted repositories that each define a skill with that name. In your setup, the agent receives two `code-review` skills, distinguished by their paths.